`limit` is an optional numeric query parameter on the Claude API's List Compliance Group Members endpoint (`GET /v1/compliance/groups/{group_id}/members`). It sets the maximum number of results the request returns. The default is 500, the smallest accepted value is 1, and the largest is 1000. A request that ends in `?limit=100`, for instance, asks for no more than 100 group members in that response.